An infrastructure team requires long-running processes on workstations to start through the company's own launcher program. Claude Code's background work doesn't, and the administrator's first thought is to forbid it in the employee handbook.

Claude Code managed settings give him two enforceable choices for agent view, the feature set for background agents. The blunt choice is `disableAgentView`, which turns off `claude agents`, the `--bg` flag, the `/background` command, and the on-demand supervisor.

The alternative keeps the feature available. `processWrapper` configures a required corporate launcher that prefixes the background-agent supervisor, its workers, and the other covered background processes. Since his developers depend on background work and the company already has a launcher, he sets `processWrapper` instead of turning agent view off.